A developer behind a gardening-advice chatbot sets up each environment with a Python script. He wants the bot's model requests fixed to US processing, and he wants the deploy log to show a line proving that the setting was saved.

Both come from one call in Claude Managed Agents (beta). The agent, a reusable configuration referenced by ID, is created with `model` as an object holding `inference_geo`, the field that pins where inference runs. The response returns the value inside the agent's `model` object:

```python
agent = client.beta.agents.create(
    name="Geo-pinned assistant",
    model={
        "id": "claude-opus-5-6",
        "inference_geo": "us",
    },
    system="You are a helpful assistant.",
)

print(f"Inference geo: {agent.model.inference_geo}")
```

He swaps in his own name and system prompt and logs `agent.model.inference_geo`. A model that lacks support for `inference_geo` would return a 400 error instead.